Account linking for a logged-in user is a special case of Sign in with Claude (beta) that changes the normal sign-in steps. The browser's session can't be trusted by itself, because someone can trick the browser into logging in to the wrong account, for instance with an emailed sign-in link. If your app linked Claude to that account, the user's later sign-ins would go there, which is why extra steps are needed.